`agent.tools` and `agent.mcp_servers` can be updated through UpdateSession (`POST /v1/sessions/{session_id}`) in the Claude Managed Agents beta. They cover the tools and MCP servers in the session's agent configuration. A change made this way is a session-local override, meaning it applies to that one session. The session must be `idle` when the update is sent.